Getting the same skill behavior as the Claude Code CLI from a Claude Agent SDK agent takes no skill-specific configuration. User and project skills that were discovered are enabled and the Skill tool is available whenever `query()` is called without the `skills` option. Which skills get discovered is a separate matter, decided by the filesystem sources being loaded. A skill under `.claude/skills/` is picked up automatically when `"project"` appears in `settingSources`, the option that Python spells `setting_sources`.